A trade journalist covering contact centers wants to know what pushes an AI vendor to leave one model supplier for another. ASAPP's move to Claude, as told in Anthropic's case study, began with limitations of its initial foundational AI provider. Using that provider's models forced ASAPP to implement complex processes around each request. Before a request went out over the public internet, ASAPP had to identify sensitive information and remove it. When the response came back, ASAPP had to reinsert that information. The case study calls the challenge particularly acute in customer service, where accurate handling of personal information is crucial. ASAPP, which has applied AI to contact centers for over a decade, went looking for a more secure solution and found Claude in Amazon Bedrock.